The portfolio platform, for example Orion Connect or Addepar, is one of three kinds of system that Step 4 of the estate-and-tax-brief skill reads for actual account data, alongside the custodian and the alts platform. Its contribution is consolidated titling, meaning how accounts are registered, across held-away and multi-custodian accounts. That view goes beyond what any single custodian shows. The skill is part of Claude for Financial Advisors, Anthropic's plugin of workflows for advisors.